About 250-300 words in four paragraphs is the target for a written description of a research project that could double as an abstract. The second paragraph, on approach and novelty, gets 3-4 sentences. The other three get 2-3 sentences each: setting and problem first, why it will work (risk mitigation and the researcher's advantage) third, and impact and timeline last. The Bio-Research plugin's scientific-problem-selection skill names this the 1-page written summary in Skill 8, Integration and Synthesis.